Mei is building a trip planner and has added a helper agent that compares hotels. She is unsure how her code should send that helper a request, and whether it shares the context of the planning conversation. The Claude Agent SDK distinguishes two roles that settle both questions.

The main agent is the one the developer talks to, through `client.query()` on a `ClaudeSDKClient` in Python:

```python
await client.query("Plan three days in Lisbon")
```

Sub-agents are the main agent's workers. The main agent spawns them via the `Task` tool, and they run with isolated context. Mei therefore addresses her request to the planner, which is the main agent, and the hotel comparer works for the planner as a sub-agent with a context separate from the planner's own.